A `-dirty` marker in the name of a file from a Claude Security plugin scan in Claude Code means that the scanned tree included uncommitted changes. The marker keeps a report linked to the code it actually describes. The file that carries it also states the scanned commit, the effort used, the counts by severity and how thorough the verification was. It is called the revision stamp, and its name follows the pattern `CLAUDE-SECURITY-REVISION-<sha12>.json`.